When an application shows users "what Claude was thinking" from a Claude API response, the words on screen were written by a second model. That model takes the complete reasoning Claude did before answering and condenses it while preserving the key ideas. The condensed text is delivered in the response's thinking block, which is therefore best labeled a summary and not presented as a verbatim transcript of Claude's thoughts.